Midway through a migration, a community radio station's Go scheduler talks to Claude in two styles. The newer code that writes show blurbs uses the Anthropic SDK, while the older playlist-notes code still builds raw HTTP requests. The developer wants Claude API activity from both paths linked to the station's own traces.

One OpenTelemetry type, `propagation.TraceContext{}`, serves both paths in different ways. For the Anthropic Go SDK it is registered as the propagator, which lets the SDK send the `traceparent` header that API spans need in order to join a trace:

```go
otel.SetTextMapPropagator(propagation.TraceContext{})
```

Code that bypasses the SDK, whether raw HTTP or another client, injects the active span's trace context into the request headers itself:

```go
propagation.TraceContext{}.Inject(ctx, propagation.HeaderCarrier(req.Header))
```

In the second line, `ctx` carries the active span and `req` is the outgoing request to the Claude API.